**Moving a finding between two Claude Code sessions**

When you run two Claude Code sessions yourself and one discovers something the other needs mid-task, the way to relay it is a request to Claude. In the session that holds the finding, tell Claude to send it to the other session. The mechanism Claude uses to carry it over is called cross-session messaging.